**Debugging help wanted:** The error says no list price is available for the model, but my main agent's model is priced. Same config works when I leave `budget` out. Where else should I look?

**Answer:** Check every model the session could use. A Claude Managed Agents session budget (beta) measures spend at public list rates, so it can track only what the platform can price. Creating a budgeted session returns that 400 error when any of these uses a model with no public list price:

- the session's own agent;
- an agent in the `predefined_agents` list of `subagents` or of `workflows`;
- the advisor set in the agent's multiagent configuration.

Since your main agent is fine, the unpriced model belongs to a predefined agent or the advisor.